**Our research team needs a stronger starting model than everyone else on Claude Enterprise. Am I stuck with one default for the entire company?**

You aren't. Besides the organization default, Claude Enterprise lets you set default models by role through Custom Roles. Go to Organization settings > Roles, select the role, and open its Models tab. You could, for instance, make Claude Opus the org default under Organization settings > Models, then make Claude Fable the default for your research and analysis roles. This builds on the role-based access control (RBAC) groups you've already created, which are how you assign custom roles to sets of users.